A CTO has overhauled his department's workflows around AI-assisted development and must report whether the changes are taking hold. He needs a few figures that he can watch over time.

Fiona Fung, Director of Engineering for Claude Code and Claude Cowork, recommended three numbers at Code w/ Claude SF 2026. Onboarding ramp time, meaning how soon an engineer, designer or product manager starts being effective, should go down. Pull request (PR) cycle time should go down. Claude-assisted commits should go up. Fung singled out PR cycle time as worth digging into, because it might show where a pipeline is struggling to scale: with so much more code generated, build systems and continuous integration (CI) may struggle to keep up. On the commit figure, she warned not to confuse throughput with success, since the real metric is measuring the thing one is trying to solve.